# SEP-3392 and the MCP Extension Lifecycle: What Changed and What Stayed

A SEP is a numbered proposal for changing the Model Context Protocol (MCP) or the way the project is run. SEP-3392, titled Extension Lifecycle, was created on 2026-09-25, has the type Process and has reached Final status. As a Final SEP it records the design as accepted, and the current MCP specification remains the authority for requirements.

The proposal governs how MCP extensions mature. An extension begins as Experimental, may advance to Beta, and then becomes Stable or is promoted into the core specification. These rules take the place of three parts of the earlier SEP-2133: its identifier rule, which demanded a new identifier for every breaking change, and its steps for creating, iterating on and promoting an extension.

Two reviews act as gates. Reaching Beta takes an Extensions Track SEP, and that SEP must contain a Security Implications section. Reaching Stable takes a second, full SEP review.

For people who run MCP clients and servers, the reach of SEP-3392 is narrow. It alters process only, so every message on the wire is the same as before, and extension negotiation is untouched. There is no protocol reference implementation to study, because a Process SEP has none. What it delivers on reaching Final is a set of documentation changes and moves of specification directories.

Repository names also stay put. The stage appears in a directory (`specification/experimental/`, `specification/beta/` or `specification/stable/`) and no repository is renamed, which keeps repository URLs, package names and module paths as they were. The existing Experimental repositories, such as `experimental-ext-interceptors`, are left unchanged.